**Troubleshooting: a Claude apps gateway that won't start or won't sign anyone in**

These entries cover the Claude apps gateway, the self-hosted server started with `claude gateway --config gateway.yaml` that sits between Claude Code clients and a model provider. Work down the list and stop at the first symptom that matches, because the earliest failure locates the problem.

**The process exits during boot.** A healthy start prints a line containing `claude gateway listening on`. When the process quits before that line, the last line of stderr names the problem.

**The discovery request fails.** `curl -s https://<gateway>/.well-known/oauth-authorization-server | jq` should return `issuer`, `device_authorization_endpoint`, `token_endpoint`, and `grant_types_supported` (the device_code grant and `refresh_token`). Success confirms a running gateway, a valid config, and passed boot checks. Failure means that boot didn't complete, and stderr is the place to look.

**The device authorization request fails.** `curl -s -X POST https://<gateway>/oauth/device_authorization | jq` normally returns `device_code`, `user_code`, `verification_uri`, `verification_uri_complete`, `expires_in`, and `interval`. A failure has two causes: the gateway can't reach Postgres, or the database role can't write. Check the connection string and the grants.

**The browser never reaches the identity provider (IdP).** After you open `verification_uri_complete` and confirm the code, the IdP's sign-in page should load. If it doesn't, make sure that the redirect URI registered in the IdP is exactly `https://<gateway>/oauth/callback`.

**The IdP page loads, then the browser bounces back with an error.** The gateway's audit log holds the reason, for example `email domain not allowed`.

**Sign-in works, but the model provider is still untested.** Amazon Bedrock and Google Cloud's Agent Platform instance credentials resolve on the first request, so a successful sign-in doesn't exercise them. Send a prompt from the signed-in Claude Code session to test the upstream.